A developer at a bike-sharing operator needs an instruction that Claude Fable 5.1 should read for the next step only, after which it should stop mattering. Her current workaround pastes the instruction into the conversation and strips it out before the following request.

The Claude API has a feature for this, the turn-scoped system message. It is an entry in the `messages` array with `role: "system"` and `clear_at: "next_user_message"`, and the API clears it once a later user message exists, so her code removes nothing:

```python
messages.append(
    {
        "role": "system",
        "content": "First privately list what you need next; then request every item that doesn't depend on another's result in this one response.",
        "clear_at": "next_user_message",
    }
)
```

The feature is in beta, so each request must carry the beta header `mid-conversation-system-clear-at-2026-08-21`. In the Python SDK she passes it as `betas=["mid-conversation-system-clear-at-2026-08-21"]` to `client.beta.messages.create`.